**Worked example: following a Zoom RTMS app's socket path from browser to backend**

Suppose an app built on Zoom Realtime Media Streams (RTMS) is served by nginx under the prefix `/my-app/`, the example used by the RTMS quickstart in the Zoom plugin of Anthropic's knowledge-work-plugins repository. The quickstart requires the client's Socket.IO path to match the nginx config, and this example traces how the two sides line up.

The page loads with the pathname `/my-app/`, and the client runs this code:

```javascript
const socketPath = window.location.pathname.includes('/my-app') 
    ? '/my-app/rtms-socket' 
    : '/rtms-socket';
const socket = io({ path: socketPath });
```

Because the pathname contains `/my-app`, `socketPath` becomes `/my-app/rtms-socket`, and `io({ path: socketPath })` connects there. Had the page been loaded from a URL without that prefix, the same code would have picked `/rtms-socket`.

On the proxy, the quickstart defines a location with that same prefixed path:

```nginx
location /my-app/rtms-socket {
    proxy_pass http://YOUR_RTMS_BACKEND_HOST:3000/rtms-socket;
    proxy_http_version 1.1;
    proxy_set_header Upgrade $http_upgrade;
    proxy_set_header Connection "upgrade";
}
```

The `proxy_pass` line forwards the traffic to `/rtms-socket` on the backend's port 3000, which is also the port that the quickstart's RTMSManager example listens on with `app.listen(3000, ...)`. `YOUR_RTMS_BACKEND_HOST` stands in for a real hostname. The three remaining lines handle the WebSocket connection: nginx speaks HTTP/1.1 to the backend, passes `$http_upgrade` as the `Upgrade` header, and sets `Connection` to `"upgrade"`.